**The repair counter: an analogy for async tools on the Claude Messages API**

A customer who leaves a watch at a repair counter gets a ticket at once and the watch later. Async tools on the Claude Messages API follow that pattern. Claude is the customer, the developer's application is the shop, and the `tool_use_id` of the call is the ticket number.

The ticket is a `tool_result` block whose `status` is `"running"`, which the application sends as soon as Claude calls a slow tool. The repaired watch is another `tool_result` block for the same call, sent when the work is finished. Both carry the same number:

```json
{ "type": "tool_result", "tool_use_id": "toolu_01", "content": "Started job 12. The tests are still running.", "status": "running" }
```

```json
{ "type": "tool_result", "tool_use_id": "toolu_01", "content": "227 passed, 1 failed: test_login" }
```

The shop also keeps the ledger. The API offers no list of running calls, and it works out the state of each call from the conversation alone. Running the job, remembering which calls are still open and sending each outcome when it's ready are all duties of the application.

The analogy fails at one point. A customer with no other errands sits in the shop and waits, but Claude does not do any waiting itself. In a request to `claude-opus-5-6` that declares the wait tool (`{ "type": "wait_20261101", "name": "wait" }`) in `tools`, Claude calls `wait` when it has nothing else to do or say, and that response is then over. The application holds back its answer to `wait` until a slow result is ready. During that stretch, no request to the API is open.